**Q: For years I've wrapped Node event emitters in `new Promise()` so I can await them. I was about to do the same with the `.on()` listeners on a Claude stream in the Anthropic TypeScript SDK. Any reason not to?**

Skip the wrapper. The stream from `client.messages.stream()` provides `finalMessage()`, which already handles all completion, error and abort states internally. A hand-written promise around `.on()` events would only repeat that work. Keep `.on()` for reacting to deltas, and await `finalMessage()` to wait for the end:

```typescript
import Anthropic from "@anthropic-ai/sdk";

const client = new Anthropic();

const stream = client.messages.stream({
  model: "claude-opus-5-6",
  max_tokens: 64000,
  messages: [{ role: "user", content: "Hello" }],
});

stream.on("text", (delta) => process.stdout.write(delta));

const message = await stream.finalMessage();
```

The awaited value is the complete `Anthropic.Message` for the Claude API response.